**I'm setting up Anthropic's product-legal plugin for our small team, and we haven't hooked up anything like a regulatory feed or a case management system. My guess is that it still works and we just upload files by hand. Have I got that right?**

Yes. In the Product Counsel plugin (`product-legal`) from the `anthropics/claude-for-legal` repository, a feature that relies on an external integration looks to an MCP server, the component that connects the plugin to that outside system. This applies to document management, launch trackers, eDiscovery, case management and regulatory feeds. When your environment has an MCP server for one of these, the relevant features use it. When it has none, the plugin falls back to file upload and manual workflows.